**Q: What goes inside a Claude skill folder?**

One file is required: SKILL.md, the main skill file. Anthropic's "The Complete Guide to Building Skills for Claude" describes three optional directories alongside it. Executable code goes in scripts/, documentation goes in references/, and templates and similar files go in assets/. The files shown inside those directories below are the guide's examples, not requirements.

```
your-skill-name/
├── SKILL.md              # Required - main skill file
├── scripts/              # Optional - executable code
│   ├── process_data.py   # Example
│   └── validate.sh       # Example
├── references/           # Optional - documentation
│   ├── api-guide.md      # Example
│   └── examples/         # Example
└── assets/               # Optional - templates, etc.
    └── report-template.md # Example
```